For a weekend hackathon, two friends are building a homebrewing helper in TypeScript. Claude should remember earlier batches and what went wrong with them, and a plain folder on their machine would be storage enough. They would rather not spend Saturday writing code to list, create and edit files.

The Claude memory tool lets Claude keep files under `/memories` across conversations, with the application executing every file operation. The TypeScript SDK ships a finished implementation of that handler, `BetaLocalFilesystemMemoryTool`, which stores the memory files on the local filesystem. The Python SDK includes a ready-made version under the same name.

Should the friends later move their notes to a database, TypeScript's `betaMemoryTool` helper lets them plug in their own storage. These helpers belong to the SDK's beta namespace, while the memory tool itself requires no beta header.